A data engineer at a medical billing firm sketches an overnight pipeline on the Anthropic API: submit thousands of requests as one bulk job, upload documents ahead of time, and attach reusable skills. His team works in a HIPAA-ready API organization.

That design depends on three features he cannot reach. On a HIPAA-ready API organization, the Batch API, the Files API (beta) and the Skills API (beta) are not accessible to users, and they are not covered under Anthropic's Business Associate Agreement (BAA). He needs to plan the pipeline without them. The Messages API is covered as an Eligible Service under the BAA, although only certain Messages API features are included in that coverage.